**Boxes in rows on a solid background**

Henrik, an architect, dislikes that his studio's site is a tidy grid of boxes on plain white. He wants a layout with some depth.

The frontend-design skill, an example set of custom instructions for Claude in Anthropic's November 19, 2025 article "How to create Skills: Key steps, limitations, and examples", treats layout and background as two focus areas. Under spatial composition, it calls for unexpected layouts: asymmetry, overlap, diagonal flow and grid-breaking elements, with either generous negative space or controlled density.

Under backgrounds and visual details, it asks Claude to create atmosphere and depth rather than default to solid colors, with effects and textures that match the overall aesthetic. The forms it lists are gradient meshes, noise textures, geometric patterns, layered transparencies, dramatic shadows, decorative borders, custom cursors and grain overlays.